Passing work from one AI agent to another, keeping watch on places for change, and sharing sources with one's organisation and partners are offered together by a single plugin, according to that plugin's own description. The plugin is Emem, listed in the Claude marketplace as memory for AI agents that is grounded in the physical world.